Consider a browser with an open session for account A in your product. You ignore that session while handling a connector connection, and the person signs in with Claude as somebody else. Under Claude Platform's beta flow for signing up from a connector, you pick the account that applies, log the person in to it, and identify it on the permission screen where access for Claude is approved. One action is ruled out: account A, the one with the earlier session, must not have this sign-in's `sub` saved on it. The `sub` is what your server looks up accounts by first.